**What ships in the Claude Managed Agents built-in toolset?**

*Full list with exact names, please.*

The built-in agent toolset of Claude Managed Agents (beta) holds eight tools:

- `bash` runs bash commands in a shell session.
- `read` reads a file from the sandbox filesystem.
- `write` writes a file to the sandbox filesystem.
- `edit` replaces a string within a file.
- `glob` matches file names quickly using glob patterns.
- `grep` searches text with regex patterns.
- `web_fetch` retrieves content from a URL.
- `web_search` searches the web for information.

These names are also the values you use to identify a tool when configuring it. One platform exception applies: `web_fetch` and `web_search` are not available on Amazon Bedrock.